"We're under the limit, I counted," says the developer of a courier company's depot scoreboard, whose job still gets refused partway through loading Claude course records. The job paces itself against the Admin API's rate limit and fires several requests in parallel.

The count misses a second ceiling. `GET /v1/organizations/academy/enrollments`, the call that lists Claude Academy enrollments, has a limit of its own besides the Admin API's rate limit. A 429 from it means that the organization sent too many requests.

Two changes fix the job. When a 429 arrives, read the `retry-after` header, wait that number of seconds, and try again. Then drop the parallelism and send one request at a time. If the scoreboard needs many records, raising `limit` from its default of 20 toward the maximum of 1,000 means fewer pages to request.